`"advisor"` is the key inside an agent's `multiagent` block that switches on mid-turn consultation of a second model in Claude Managed Agents (beta). Its value holds `type`, set to `"enabled"`, and `model`, set to the advisor's model ID:

```json
"multiagent": {
  "type": "multiagent_20261001",
  "advisor": {"type": "enabled", "model": "claude-opus-5-6"}
}
```

Those two fields are the whole shape. The member has no `max_uses`, `max_tokens` or `caching` field.